A sports-statistics site has separate Claude workspaces for its live-score bot and its editorial tools. The bot should stay confined to its own workspace, while an inventory script needs to reach both workspaces and admin endpoints.

Personal keys and service account keys, introduced in the Claude Console on August 27, 2026, act as you or as a service account, and each can be scoped to a single workspace or to the organization. The bot gets a key scoped to its one workspace. The script gets a key scoped to the organization, which works on admin endpoints and in any workspace where its account is a member and can use the API. Its account therefore needs membership in both workspaces.

A later limit applies: as of January 7, 2027, API keys by default could no longer perform sensitive actions, such as inviting members, in a Claude Console organization. Those use an access token.